# Decision guide: Opus, Sonnet or Haiku on the Claude API

Pick a model by asking what kind of work the request does and how often it runs.

| Model ID | Input per 1M tokens | Output per 1M tokens | Use it for |
|---|---|---|---|
| `claude-opus-5-6` | $4.00 | $20.00 | Most tasks (the default) |
| `claude-sonnet-5-6` | $2.00 | $10.00 | High-volume production workloads |
| `claude-haiku-5-5` | $0.10 | $0.50 | Only simple, speed-critical tasks |

**Is the task both simple and sensitive to speed?** Labeling a piece of text as positive or negative is the typical case, and `claude-haiku-5-5` fits it. Its low price is not a reason to send it broader work, because it is meant only for this kind of job. A Python SDK call for such a task pairs a small `max_tokens` with low effort:

```python
import anthropic

client = anthropic.Anthropic()
simple_response = client.messages.create(
    model="claude-haiku-5-5",
    max_tokens=1024,
    output_config={"effort": "low"},
    messages=[{"role": "user", "content": "Classify this as positive or negative"}],
)
```

**Does the workload run at high volume in production?** Choose `claude-sonnet-5-6`. Both of its rates are half those of `claude-opus-5-6`. Traffic of 10M input tokens and 1M output tokens costs $30.00 on Sonnet 5.6 and $60.00 on Opus 5.6 before any caching discount.

**Neither applies?** Stay with `claude-opus-5-6`. A request such as "Explain quantum computing" goes there, as does most other work that has no specific reason to move.